# Decision Guide: Replacing Claude Sonnet 4 with Claude Sonnet 4.6 or Claude Sonnet 5

An application still pinned to `claude-sonnet-4-20250514` stopped working on the Claude API on June 15, 2026, when Claude Sonnet 4 was retired and all requests to it began returning an error. The recommended upgrade was Claude Sonnet 4.6. (Claude Opus 4, `claude-opus-4-20250514`, was retired the same day, with Claude Opus 4.8 recommended. Researchers could request continued access to the retired models through the External Researcher Access Program.) Fifteen days later, on June 30, 2026, Claude Sonnet 5 (`claude-sonnet-5`) launched as the next generation of the Sonnet family. These checks separate the two candidates.

1. **Do you need Priority Tier?** It was not available on Claude Sonnet 5. Apart from that exception, Claude Sonnet 5 had the same tools and platform features as Claude Sonnet 4.6.
2. **Do you set a manual thinking budget?** This setting was deprecated on Claude Sonnet 4.6 and returned a 400 error on Claude Sonnet 5, where adaptive thinking was on by default:

   ```
   thinking: {type: "enabled", budget_tokens: N}
   ```
3. **Do you tune sampling?** Claude Sonnet 5 answered non-default `temperature`, `top_p` or `top_k` values with a 400 error.
4. **How large are your requests?** Claude Sonnet 5 launched with a 1M token context window and 128k max output tokens. Its new tokenizer produced approximately 30% more tokens for the same text, and the exact increase depended on content and workload shape.
5. **What price do you plan for?** Claude Sonnet 5 launched at introductory pricing of $2 / $10 USD per MTok (million tokens), which became the standard price on August 10, 2026.

A yes to the first question ruled out Claude Sonnet 5. A yes to the second or third meant removing those settings before switching to it.